**Q: Just started with the Anthropic Python SDK. `response.content` is a list of blocks. Which ones are tool requests, and what fields do I read?**

Tool requests are the blocks whose `type` is `"tool_use"`. Filter for them, and a count above one tells you that Claude made parallel tool calls:

```python
tool_uses = [block for block in response.content if block.type == "tool_use"]
parallel = len(tool_uses) > 1

tool_results = []
for tool_use in tool_uses:
    result = run_tool(tool_use.name, tool_use.input)  # your own function
    tool_results.append(
        {"type": "tool_result", "tool_use_id": tool_use.id, "content": result}
    )
```

Three fields matter. `tool_use.name` says which tool to run, `tool_use.input` holds the arguments, and `tool_use.id` becomes the `tool_use_id` of the matching result. Send the whole `tool_results` list back to the Claude API in a single user message.